# Checklist for a multi-request tool loop on the beta Messages API

An agent that calls `POST /v1/messages` on the beta Messages API repeatedly, using tools along the way, can review these settings before launch.

**Container reuse.** Pass `container` so that requests share a container. A string identifier is accepted, and so is an object whose optional `id` gives the container and whose optional `skills` array lists skills to load, 20 at most.

**Prompt caching.** The top-level `cache_control` parameter puts a cache_control marker on the last cacheable block of the request automatically.

**When to clear tool uses.** Add a `clear_tool_uses_20250919` edit to `context_management.edits`. Its `trigger` counts either `tool_uses` or `input_tokens`; an `input_tokens` value has a minimum of 1.

**How many to retain.** `keep`, with `type: "tool_uses"`, gives the number of tool uses that stay in the conversation.

```json
{
  "type": "clear_tool_uses_20250919",
  "trigger": {"type": "tool_uses", "value": 20},
  "keep": {"type": "tool_uses", "value": 4},
  "clear_at_least": {"type": "input_tokens", "value": 5000},
  "exclude_tools": ["save_note"]
}
```

The numbers and the tool name are illustrative choices.

**Whether a clearing is large enough.** `clear_at_least` sets a floor. In the example, the context is left untouched unless 5000 tokens or more can be removed.

**What must survive.** Uses of any tool named in `exclude_tools`, such as `save_note` above, are preserved from clearing.

**Tool inputs.** The optional `clear_tool_inputs` takes a boolean that says whether to clear all tool inputs, or an array of strings that picks specific tool inputs to clear.